AI access to BugSnag, PactFlow, QMetry, Reflect, Swagger, Zephyr and QTM4J, all of them SmartBear tools, is the stated purpose of one plugin in the Claude marketplace. That access comes through an MCP server, which the listing describes as being "for AI access to SmartBear tools". Someone who works with Zephyr or Swagger and wants an AI to reach it would look for the plugin under the name SmartBear MCP, at claude.com/marketplace/plugins/smartbear-mcp.